**The test runner or a flag**

The test runner, or a flag, is where settings under test live while a measured latency search weighs many changes to a Claude API workload on an eval. Only the chosen result's changes go further, and they go one change at a time. They arrive as uncommitted edits, or as one patch file per change when the person who owns the decision is away. A commit happens only on that person's word.